Zoom AI Services Scribe has four audio and media formats called out in its docs: `WAV`, `MP3`, `M4A` and `MP4`. For batch jobs, the OpenAPI description gives the rate limit label `LIGHT`. The Zoom plugin's Scribe API reference, part of Anthropic's knowledge-work-plugins repository, notes both points among the current limits and constraints that it observed in Zoom's sources.